**Q: My Claude Code cloud session started from an uploaded copy of my repo. My laptop can push to GitHub fine, so the session can too, correct?**

Not automatically. A cloud session created from a bundle, which is the local repository that `claude --cloud` packages and uploads, can push back to a GitHub remote only when your GitHub connection has push access to that repository. The GitHub connection is the access you granted for cloud sessions, either by authorizing the Claude GitHub App or by running `/web-setup` to send your `gh` CLI token to your Claude account. If you want the session to push its work, confirm that this connection has push access to the repository in question.